Session reauthentication in Claude Managed Agents (beta) can interrupt an MCP Task, a long-running MCP call in a session with async tools. If it is required before the task ends, the session goes idle with an error and the script doesn't get the result. On Claude Platform on AWS, this happens 6 hours after the last user event, so send a `user.message` before then. That message doesn't reauthenticate a subagent's thread, so long MCP Tasks belong on the primary thread. On first-party Claude Managed Agents, it can happen once a session is several days old, so start long MCP Tasks in a new session.